The Enterprise Frontier Safeguards FAQ has a limit in its scope: it doesn't cover a company that gets Enterprise Frontier Safeguards (EFS) through a platform. A platform that offers EFS to its own customers should keep this in mind when those customers ask about Safety Cases, because the platform is still their contact for Safety Cases.